`budget_tokens` is the number inside the `thinking` object that turns on thinking in the Claude API's OpenAI SDK compatibility layer, for models other than Claude 5 and later models and Claude Mythos Preview. The form is `{"type": "enabled", "budget_tokens": N}`. `N` must be at least 1,024 and less than whichever of `max_tokens` or `max_completion_tokens` the request sets. This Python call uses an OpenAI `client` whose base URL is `https://api.anthropic.com/v1/`:

```python
response = client.chat.completions.create(
    model="claude-sonnet-4-6",
    max_tokens=4096,
    messages=[{"role": "user", "content": "Who are you?"}],
    extra_body={"thinking": {"type": "enabled", "budget_tokens": 1024}},
)
```